**File store bucket checklist (Kubernetes)**

The file store bucket holds file contents when self-hosted Claude Managed Agents runs on Kubernetes with the preview Files API turned on. It can be in Amazon S3, Google Cloud Storage, or Azure Blob Storage. Confirm each point when you create it:

- It is private.
- It holds nothing else.
- No rule on it deletes objects.
- No rule on it archives objects.
- No rule on it locks objects.